**Q: I've always opened cold emails by saying something nice about the company. Why does the outreach-composer skill steer away from that?**

Because a compliment opener reads as mass mail. The gotchas file for outreach-composer, a skill in Anthropic's Small Business plugin, calls "I've been following your work and I'm impressed by what you're building" the most recognizable line in cold email. Everyone sends it, the file argues, so the first sentence signals a mass send and nothing after it gets read.

The skill favors opening with a specific fact about the prospect. Its bad example says the sender was "really impressed by the portfolio you've built." Its good example is "Saw you filed for the Kellogg Street building. Congratulations." In the file's words, "A fact beats a compliment," and it also proves that someone actually looked.